Error messages and results from an analysis can contain patient or other restricted data, so they need a check before they go back into a Claude chat. The code that Claude wrote should itself be run on the sensitive file outside Claude. Both precautions come from the data-sharing lesson of AI Fluency for Scientists, a Claude Academy course in beta.